For a harness to require approval before an action takes effect, it has to know which tools make changes, so those tools carry a mark. The executor of the main agent's tool calls also needs a limit: only declared tools run, and no arbitrary tool name gets forwarded to a shared backend. Both pieces of advice appear in the fold step of Anthropic's single-agent-loop-kit, the second under the heading "Only run what you declared."